**Claude's verification-code finding, compared by plan**

Anthropic lets users have Claude find a two-step verification code when a site requests one during a browser task. Availability and defaults differ by plan. The comparison below reflects the Claude changelog entry dated December 18, 2026.

| Plan | Status as of December 18, 2026 | Notes |
|---|---|---|
| Pro, Max, Ultra | Already available | Had the feature ahead of general availability on Team plans |
| Team | Newly generally available | On by default; admins can turn it off in Organization settings |
| Enterprise | Scheduled to turn on by default on January 19, 2027 | Date was still in the future at the time of the entry |

**Which browsers are covered.** Code finding applies to tasks in three browsers: the cloud browser, Claude in Chrome, and the browser built into Claude Cowork. The cloud browser is not part of Team or Enterprise plans, which leaves the other two for organizations on those plans.

**What the user sees.** A found code is displayed on a verification code card whose buttons read Dismiss, Type it instead and Fill in. Claude needs the user's OK before it fills anything. Any code that Claude finds is visible to Claude, and a user who prefers to do so can type the code personally.

**Two levels of control on Team plans.** The admin decides, in Organization settings, whether to leave the default in place or switch the feature off. While it is on, the user decides whether Claude fills a given code.